When a Claude Managed Agent calls a custom tool, the application has to find the code that answers the call. The MongoDB Atlas fraud-review recipe in the Claude Cookbook (June 22, 2026, Python) does this by looking up the tool name in a dict and passing the tool input to the function it finds. The names covered are `verify_mandates`, `get_transaction`, `hybrid_search_similar_frauds`, `detect_fraud_ring` and `record_decision`. A call to `escalate` goes to a human reviewer, so no function is registered for it. That host-side dict is called `HANDLERS`, and one entry looks like this:

```python
"detect_fraud_ring": lambda inp: tool_detect_fraud_ring(coll, inp["account_id"]),
```